A conversation already in progress carries the old MCP server name in its history, so fixing a name that Claude Opus 5.6 refuses takes more work than in a new one. With the MCP connector, the new name goes into `mcp_servers` and `tools`, and also into the history you resend. That counts as editing earlier turns, and blocks that fail as a result might have to be dropped. The field to change sits on each `mcp_tool_use` block: `server_name` (Java and PHP: `serverName`; C# and Go: `ServerName`).